**I assumed the Migma plugin was only for writing emails and had nothing for domains, DNS or webhooks. True?**

That assumption is mistaken. The tool list for Migma, the email marketing plugin on the Claude marketplace, includes six tools in those areas. Three are named for domains: `migma_check_domain_availability`, `migma_buy_domain` and `migma_create_managed_domain`. One deals with DNS, the system of records attached to a domain name: `migma_add_dns_record`. The remaining two are for webhooks, which are automated notifications sent to a URL: `migma_create_webhook` and `migma_delete_webhook`. These sit in the same list as Migma's campaign, contact and export tools.